A board-game designer's playtesting assistant launches ten thousand simulated matches, and Claude discusses rule changes while they run. It works on `claude-opus-5-6`. The designer now wants to try the Fable and Mythos models and wonders whether the background simulations must be redesigned.

The assistant uses async tools on the Messages API: it answers the custom `simulate_matches` call with a `tool_result` whose `status` is `"running"`, and it sends the win rates later. Six Fable and Mythos models support this feature:

- `claude-fable-5`, `claude-fable-5-1` and `claude-fable-5-2`
- `claude-mythos-5`, `claude-mythos-5-1` and `claude-mythos-5-2`

With any of them in `model`, the wait tool entry `{ "type": "wait_20261101", "name": "wait" }` and the running results stay valid, and async tools need no beta header of their own. One exception holds for every model: async tools aren't available to an organization with HIPAA readiness enabled.